**`/heapdump` doesn't show up in the menu**

*I typed `/` in Claude Code and scrolled the whole list, but there's no `/heapdump`. Was it removed?*

It still exists. `/heapdump` is one of the few commands that Claude Code hides from the `/` command menu, so browsing the list won't find it. Type the whole name yourself at the start of your message:

```
/heapdump
```

The command helps diagnose high memory usage by writing a JavaScript heap snapshot and a memory breakdown to `~/Desktop`, or to your home directory when that folder is missing. If you report the problem, attach only the `-diagnostics.json` file and keep the `.heapsnapshot` private, since it can hold your full conversation and credentials.